Telemetry destinations left beta in Anthropic's `ant` CLI with version 2.21.0, released on 2026-12-16, which added support for them outside beta. Six days earlier, version 2.19.0 (2026-12-10) had added the field `delivery_health.traces` to the beta telemetry destinations. Version 2.21.0 also made an addition for Amazon Bedrock: two new caller types, IAM user and root user.